Rafael has two pieces of code for his language-school agent. One fetches a class timetable when a student happens to ask about it. The other records a metric whenever a turn ends. He is unsure whether both should be offered to the model. The Claude Agent SDK has two mechanisms, and the difference lies in who makes the call.

A tool is called by the model, mid-turn, and the model knows that it exists. The timetable lookup fits here, defined in Python with the `@tool` decorator and a description that guides the model's decision.

A hook is called by the SDK on a lifecycle event, and it is invisible to the model. The metric fits here, registered under the `Stop` event, which fires when the agent turn completes.